Claude accelerates a literature review in three ways. It searches databases systematically, it evaluates how relevant each paper is to the researcher's specific research questions, and it organizes the findings. A thorough review otherwise requires reading hundreds of papers to identify the dozen that matter. With Claude doing that mechanical sorting, the researcher's attention goes to synthesis and original analysis. In Claude Academy's literature review workflow, the database being searched is PubMed, which must be connected to Claude.